# Decision guide: LSP tool or Monitor tool in Claude Code?

Two built-in Claude Code tools feed Claude information as work goes on. Which one fits depends on where the information comes from.

**You want Claude to catch type errors in its own edits.** Use the LSP tool, which draws on a running language server. It reports type errors and warnings automatically after each file edit, so no separate build is needed for Claude to see and fix them. It needs a code intelligence plugin for your language and stays inactive in cloud sessions.

**You want Claude to understand how code connects.** This is also LSP. Claude can call it to go to a definition, gather all references, check the type at a position, list a file's symbols, search the workspace for a symbol name, locate an interface's implementations, or follow a call hierarchy.

**You want Claude to react to something that changes over time.** Use the Monitor tool, which watches in the background while the conversation carries on. Typical requests are tailing a log for errors, polling a PR or CI job for status changes, watching a directory, following a long-running script's output, and reporting messages from a WebSocket feed.

**The thing you are watching already pushes events.** Most Monitor watches run on a small script that Claude writes and starts in the background, with each output line reaching Claude as it arrives. When a server sends events over a WebSocket, Claude can skip the polling script and connect directly.

**You want a watch to begin without asking for it.** A plugin can declare monitors, and those start automatically when the plugin is active.